# Letter to a new teammate about our coordinator's web access

You asked why editing the summarizer's `web_fetch` list did not give it a new site. The answer lies in how multiagent sessions work in Claude Managed Agents, where a coordinator agent has a roster of other agents and each thread is reached through a chain of calls.

Picture that chain as a series of gates. The summarizer's thread is subject to its own domain lists, to the lists of every agent that called it, and to the lists the coordinator has right now. A host must appear in all the `allowed_domains` lists to be reachable, and appearing in any one `blocked_domains` list shuts it out. That makes allow-lists an intersection and block-lists a union. Your edit added a site that the coordinator does not allow, and a roster agent can only shrink access, never enlarge it.

Be careful about replacing the list outright. If the summarizer's allow-list stops overlapping the coordinator's, the tool remains available, but every call comes back with `url_not_allowed`. The model is told through the tool description. We avoid this by choosing roster entries from within the coordinator's list.

Two settings behave differently. `max_content_tokens` (the cap on fetched text for `web_fetch`) and `user_location` (for `web_search`) are never combined. An agent's own value wins; without one, the caller's applies, and after that the coordinator's. So the summarizer's `"max_content_tokens": 50000` holds even if the coordinator sets another number. Roster entries written as `{"type": "self"}` follow the coordinator.

One participant sits outside all of this: the outcome grader runs with neither `web_search` nor `web_fetch`, so no domain list gives it web access.